**Cheat sheet for `stop_reason` with a resultless server call?**

*Async tools, Claude Messages API. Short version, please.*

This applies when a response holds a `server_tool_use` or `mcp_tool_use` block with no result, so no later block carries its `id` as `tool_use_id`. The next request depends on `stop_reason`:

- `pause_turn`: Put the response back in `messages` and send the request with no `user` message after it.
- `tool_use`: Answer all of the response's `tool_use` blocks in a single `user` message, and don't hold a wait call.
- Any other value, such as `max_tokens`: Leave the response out of `messages`.

In the first two cases the API runs the pending call when your request arrives. While that call is unfinished, a `user` message can contain only `tool_result` blocks.